Marcus, a product manager, wants to search only his company's shared drive and wiki for a launch plan. He is about to type "Google Drive" into the filter and isn't sure that is the name the search expects.

According to the Glean API reference in the enterprise-search skill from Anthropic's claude-tag-plugins repository, a datasource value, which names the source app a document comes from, is a lowercase app name. Common ones are `gdrive` (Google Drive), `slack`, `confluence` (Atlassian Confluence), `jira` (Atlassian Jira), `github`, `gmail`, `salesforce`, `notion`, `linear` and `asana`.

Google Drive is therefore `gdrive`. To cover both of his sources in a `POST /rest/api/v1/search` request, Marcus lists them in `datasourcesFilter`:

```json
{
  "query": "launch plan",
  "requestOptions": {
    "facetBucketSize": 10,
    "datasourcesFilter": ["confluence", "gdrive"]
  }
}
```

For a single app, the string field `datasourceFilter` takes one value, such as `"slack"`.